An internal help contact in a Claude Team or Enterprise organization can be updated after it is first set. A Primary Owner or Owner returns to the Internal help contact section, edits the Email or Name (optional) field, and saves again. Since no confirmation email is sent, a new address should be checked before it is saved.